**Is there server-side conversation storage for Claude, and what's the lifetime? I need numbers for a design review.**

Yes, in beta. The Claude API feature is called message threads. The API holds the conversation, so requests after the first send only the new messages instead of the entire history.

Two numbers belong in your review:

- **5 minutes:** Design for a thread to expire this long after the last response that the API stored.
- **1 hour:** The API deletes every thread no later than this after its last use.

Threads are best-effort, so treat them as temporary and keep your own copy of the conversation. If a later request gets a 404 error with `error.details.error_code` equal to `thread_not_found`, resend the full conversation and begin a new thread.